**`thinking` blocks in Claude Fable 5.2 conversations**

`thinking` blocks carry the model's reasoning in Messages API responses. With Claude Fable 5.2, pass them back unchanged on every turn, including the empty ones. Claude Fable 5.1 can't read blocks that Claude Fable 5.2 produced. If a router or a fallback moves a conversation from `claude-fable-5-2` to `claude-fable-5-1`, the API drops those blocks, the request succeeds, and Claude Fable 5.1 runs without that reasoning.